**What decides which analytics API applies to us?**

*Is it company size? The metrics we want? I can't tell what the deciding factor is between Anthropic's two product analytics APIs.*

The deciding factor is the Claude product your organization manages. Organizations that use the Claude Platform call the Claude Code Analytics API, and Claude Enterprise organizations call the Claude Enterprise Analytics API.

You will find both under the Admin API reference, which can make them look like a single API, but they are separate and use different key types. A company that has the Claude Platform as well as Claude Enterprise doesn't have to choose: it can provision both keys and use each API for its own data.